`session.error` events report sandbox problems in a Claude Managed Agents session on Amazon Bedrock that has an `s3_mount` or `s3_object` resource. The named causes are a failed mount, a failed copy, and a `working_directory` that cannot be created. That list is not complete, since `session.error` events can report other causes as well.